Ingrid organizes a cross-country cycling tour and wants lodges along the route phoned about room availability. Her list includes stops in Colorado, Nebraska and Montana, plus a starting point in Vancouver, Canada. Before relying on an AI caller, she needs to know which of these it can reach.

PlaceCall, a plugin in the Claude marketplace that phones businesses on a user's behalf, calls US phone numbers only, so a Canadian number in Vancouver is out of scope. It also excludes numbers in five states: Indiana, Louisiana, Minnesota, Montana and Nebraska. For Ingrid, lodges with Colorado numbers can be called through PlaceCall, while those with Nebraska or Montana numbers, and the Vancouver one, need another way of being contacted.